# Content blocks in a Claude response that uses thinking and tools

A reply from the Claude API is a list of content blocks, available in the Python SDK as `response.content`. When thinking and tools are both enabled, one reply from Claude Sonnet 5.5 can combine several block types. A Claude Cookbook run shows the pattern: the opening response stopped with `tool_use` and contained, in order, one `thinking` block, one `text` block and two `tool_use` blocks.

Each type keeps its content in different fields, so inspection code checks `block.type` first:

```python
for block in response.content:
    if block.type == "thinking":
        print(block.thinking)
        print(bool(getattr(block, "signature", None)))
    elif block.type == "text":
        print(block.text)
    elif block.type == "tool_use":
        print(block.name, block.input, block.id)
```

**Thinking blocks** hold the model's reasoning. On Claude Sonnet 5.5, a request with `thinking={"type": "adaptive", "display": "summarized"}` fills `block.thinking` with a readable summary. Without that `display` value the default is `"omitted"`, and the blocks arrive with empty text. A thinking block also carries a `signature`, a cryptographic signature over the full, unsummarized reasoning. In the Cookbook run, the thinking block before the tool calls and the one after the tool results were both signed.

**Text blocks** hold prose for the user in `block.text`. A text block can appear alongside tool requests, as it did when the model announced which two checks it was about to run.

**Tool-use blocks** describe one call each. The `name` identifies the tool, the `input` holds its arguments (for example `{'location': 'London'}`), and the `id` identifies that particular call (for example `toolu_016w2JwNyoLzMzEVbLpH62xJ`). Calls made in parallel within a turn have distinct IDs. When the application replies, each `tool_result` names the call that it answers in its `tool_use_id` field.